A dashboard panel at a property-insurance quoting startup has gone flat. It used to chart per-call numbers that the developer pulled out of one special event while streaming Claude's replies through Amazon Bedrock. The replies still stream, but the numbers stopped after an SDK upgrade.

That event was the `amazon-bedrock-invocationMetrics` frame, which carries Bedrock's invocation metrics. With the `anthropic` Python SDK 1.x, Bedrock streaming skips event types the SDK does not know instead of yielding them, and this frame is the only known case. Code that consumed the metrics loses them on 1.x.

The team has to decide how to treat the panel, and the SDK asks users in this position to open an issue. The opposite case is simpler: code that merely filtered those frames out of the stream can be deleted.